Authentication in an Anthropic PHP SDK middleware chain takes place inside the innermost `$next`, the closure that finally sends the request. There the SDK refreshes access tokens and signs or authorizes requests bound for cloud platforms. Two things follow. Any change a middleware makes is in place before signing, and every additional call to `$next` signs the request again.

```php
$addTrace = function (RequestInterface $request, \Closure $next): ResponseInterface {
    // the header is added first; signing happens inside $next
    return $next($request->withHeader('x-trace-id', bin2hex(random_bytes(8))));
};
```